**Worked example: porting a Claude API error handler from Python to Go**

A Python program using the Claude SDK handles two conditions by type name. It catches `anthropic.APIStatusError`, which represents non-2xx HTTP responses, and tests the error's `type` string:

```python
except anthropic.APIStatusError as e:
    if e.type == "rate_limit_error":
        ...  # handle rate limiting
    elif e.type == "overloaded_error":
        ...  # handle overload
```

The task is to rewrite the handler for the Go SDK and add a branch for a wrong model ID.

**Step 1: replace the `except` clause.** Go returns an `err` value. Declare a `*anthropic.Error` variable and pass its address to `errors.As`. This takes the place of the ordered catch chain that other SDKs use.

**Step 2: branch on `StatusCode`.** Rate limiting is status 429, which calls for a back-off and a retry unless a monthly spend cap caused it. Overload is status 529. A bad model ID or resource produces 404.

**Step 3: keep a fallback.** For unlisted statuses, log `StatusCode` and `RequestID`, which every `*anthropic.Error` exposes.

```go
_, err := client.Messages.New(ctx, params)
if err != nil {
    var apierr *anthropic.Error
    if errors.As(err, &apierr) {
        switch apierr.StatusCode {
        case 404:
            // bad model ID / resource
        case 429:
            // back off and retry
        case 529:
            // handle overload
        default:
            log.Println(apierr.StatusCode, apierr.RequestID)
        }
    } else {
        // transport-level error
    }
}
```

The final `else` has no counterpart in the Python fragment shown. It receives failures that are not API error responses.